Looking up the current organization, reading a custom field from people by ID and creating an access token for a worker each correspond to a tool available when Claude is linked with a Deel account. The token is named in `create_worker_access_token`, the custom field in `get_custom_field_from_people_by_id` and the organization in `get_current_organization`. These three tools ship with Deel, the global workforce plugin listed in the Claude marketplace.